**One check in three stages: from standalone to embedded in Claude Code**

Delba de Oliveira's July 22, 2026 article names four ways to start a verification loop, a cycle in which Claude checks and tries to fix its work: standalone, embedded, chained, or tied to a PR. This illustration follows the article's example skill, verify-log-hygiene, through the first two.

**Stage 1: the check exists.** The skill is meant for diffs that touch error handling or logging, and its `allowed-tools` are `[Read, Edit, Grep]`. Its core instructions read:

```markdown
For each log call on an error path, confirm it includes the request ID
and does not pass the request body, headers, or any user-supplied payload.

Report each violation with file:line, then fix it: add the request ID
where it's missing and strip the payload from the log call.
```

**Stage 2: standalone use.** The developer invokes the skill deliberately, once the artifact exists. The article recommends this pattern for cross-cutting checks that don't apply every time, such as license-header verification across a repo, a pre-PR accessibility audit or a pre-commit security scan. Each run costs a turn that someone must remember to take.

**Stage 3: a permanent home.** If the developer ends up running the skill after every change, it should be embedded or chained. An embedded check belongs to one specific workflow and fires automatically within the producing skill, the one that creates the artifact. The simplest version appends one instruction to that skill's body, as the article's scaffold-component skill does for a different check:

```markdown
After creating the component file, run eslint on it and
address any errors before reporting completion.
```